A courier company's data engineer is designing a warehouse table for Claude spending per depot, and her draft makes the cost code column mandatory and restricts it to the list of known depots. Real responses can break both rules.

A Usage and Cost Analytics API report grouped by `tags.claude_apps[cost_code]` counts tagged projects, chats and sessions. Its response has one row for each tag value that has usage or cost, plus one row for usage with no value. Careful tagging doesn't rule that row out, since some cost has no tag value even for a member who tags all their work. A value that starts with `anthropic:unknown` can also appear, and it isn't one of the tag's values.

Her table needs to accept an empty code and keep `anthropic:unknown` values apart from real depots. Reports with chat and session tags are in beta for eligible Claude Enterprise organizations.